**`.mcp.json` checks in Claude plugin directory validation**

`.mcp.json` must be valid JSON with every server entry matching the MCP schema, or Claude plugin directory validation blocks the plugin; invalid JSON is titled **.mcp.json can’t be parsed**. Each remote server needs a `type` of `http`, `sse`, or `ws`. Its `url` is an absolute `https://` or `wss://` URL, a `${user_config.KEY}` reference, or `""` when the plugin has no fixed endpoint. Another scheme blocks with **MCP server URL is not https**.

```json
{
  "mcpServers": {
    "my-server": {
      "type": "http",
      "url": "https://example.com/mcp"
    }
  }
}
```